# Decision guide: per-user credentials in Claude for M365

An administrator deploying the Claude Office add-ins through an LLM gateway or Vertex AI sometimes wants each user or team to hold a separate credential. Three routes come up, and only two are appropriate.

## Extension attributes: not for secrets

Microsoft Entra extension attributes are ordinary directory data. Member users of a tenant can by default read nearly all directory information, so a credential saved on one person is probably visible to coworkers and to any application permitted to read that person's full profile. Someone who reads a gateway token can use the gateway as its owner. Reserve attributes for URLs, regions, project IDs and role ARNs. The same rule covers your own Entra app registration, where `azure_api_key` and any `otlp_headers` value containing a token must also be left out.

## Bootstrap endpoint

Choose this when you want to keep Anthropic's Microsoft Entra application, or when the credential is something other than a gateway token. The manifest sets `bootstrap_url` and `entra_sso=1`, and your endpoint returns `gateway_token`, `google_client_secret` or another credential. Before responding, it validates the signature, issuer and audience of the Microsoft Entra token, so users get only their own values. `/claude-for-msft-365-install:bootstrap` builds one.

## Microsoft Entra token as the gateway credential

Choose this when you would rather have no gateway token to store. The add-in presents the user's own Entra access token to the gateway. All of the following must be in place:

* a gateway able to validate Microsoft Entra tokens
* an Entra app registration of your own
* `gateway_auth_source=entra`, `entra_sso=1`, `graph_client_id` and `entra_scope` in the manifest

`/claude-for-msft-365-install:manifest` supplies the steps. If the gateway cannot validate Entra tokens, use the bootstrap endpoint.